An agent built on the Claude API might handle tool selection one way in its early turns and another way later on. That switch comes at a caching cost, because the messages cache is invalidated by it. Worth considering for such a design is where the prompt caching breakpoints go: `cache_control` markers placed ahead of the variation point. The setting responsible for the invalidation is `tool_choice`.